`search_meetings` and `get_meeting_assets` are the Zoom MCP retrieval tools shown in the partner-built Zoom plugin's "Create a Zoom Doc" example. The first is called with a query in `q` and a date range in `from` and `to`, written as YYYY-MM-DD. The second is called with `meetingId`, which takes a meeting ID or UUID.

```text
search_meetings
  q: "Q1 planning"
  from: "2026-03-01"
  to: "2026-03-06"
```

```text
get_meeting_assets
  meetingId: "MEETING_ID_OR_UUID"
```